The Claude apps gateway runs on some serverless platforms and not others. Cloud Run works, provided the service keeps an instance running so that it avoids cold OpenID Connect (OIDC) discovery:

```yaml
min-instances: 1
```

Lambda and Cloud Functions are not options. The gateway is a long-running HTTP server, and for that reason it doesn't work on either of them.